**Q: I've litigated long enough to guess that the federal rules will be the easy part of configuring `docket-watcher`, and that state courts and particular judges will take the real work. Does that match the guidance?**

It does. The README for the `docket-watcher` template in Anthropic's anthropics/claude-for-legal repository says that federal rules can be encoded once, while state trial courts and individual judges are "where the landmines live."

The instruction to deploying teams is to give the deadline-mapper, the component that applies the team's configured deadline rules, a local-rule table for every court in the portfolio. A court left out of the table should produce `confidence: low` with `needs_verification: true`, never a silent default. Configuring these jurisdiction rules is among the steps required before the template will work in production.